Setting up your organization comes before user profile approval when one profile is to cover your whole application for Enterprise Frontier Safeguards (EFS) on Claude Platform. Do it first if you haven't already. The setup includes a workspace step, and for that step you use the Claude Console. The Console might ask about your end users as you create the workspace with EFS on.